Rosa picked one claude.ai Project for her session's usage report with `/project`, but a variable left in her shell profile names another, and her settings file names a third. Outside cloud sessions, Claude Code resolves such a conflict by sending the first of these sources that has a valid value:

1. The Project that Anthropic's servers assign, for a Remote Control session running a claude.ai Project's thread
2. The `CLAUDE_CODE_ATTRIBUTION_PROJECT` environment variable
3. A Project set with `/project`, unless an administrator set `attributionProject` in managed settings
4. The highest-precedence settings file that sets `attributionProject`
5. The organization's default from `attributionProjectPolicy`

In Rosa's ordinary terminal session, the environment variable wins over both her command and her settings file. To make her `/project` choice count, she removes the variable before starting Claude Code. Reporting by Project needs an Enterprise plan that is eligible for Project tags.